Some applications built for earlier Claude generations write the opening of Claude's answer themselves, placing it in the final assistant turn of the request. Support for that technique ends with Claude 4.6 models and Claude Mythos Preview. If your Claude API integration works this way, plan to replace the technique as part of upgrading. The feature being left behind is the prefilled response on the last assistant turn.